An IT administrator at a logistics company has been asking developers by email not to approve risky commands in their personal Claude Code configuration. He would rather enforce it centrally.

The Claude Code setting `allowManagedPermissionRulesOnly` does this. A permission rule says whether Claude may use a tool freely (allow), must prompt first (ask) or is blocked (deny). The key limits which of those rules apply from user, project and local settings files, from files passed with `--settings`, and from the `--allowedTools` flag.

```json
{
  "allowManagedPermissionRulesOnly": true
}
```

The key goes in managed settings, the ones an organization deploys. It covers all three kinds of rule, not only allow rules. If a project file holds a deny or ask rule that the company depends on, the administrator should move that rule into managed settings.